**The `resources` block for a Claude Code self-hosted runner on Kubernetes**

The `resources` block in a Kubernetes container spec sets the CPU and memory for a Claude Code self-hosted runner, the process that runs cloud sessions inside your network. Self-hosted environments are in public beta on Team and Enterprise plans. For one session, the starting values request 2 CPUs and 4 GiB of memory and limit the container to 4 CPUs and 4 GiB. They are a place to begin and not a requirement.

```yaml
resources:
  requests:
    cpu: "2"
    memory: 4Gi
  limits:
    cpu: "4"
    memory: 4Gi
```